**Q: I've been a corporate secretary for years, and most of my consents are repeats of earlier ones. Am I right that this is the work the corporate-legal plugin's written-consent skill is built for?**

Yes, that is its intended use. The skill, published in Anthropic's anthropics/claude-for-legal repository, says it "is designed for day-to-day consents with direct precedents in your repository or seed documents." It calls routine actions the right use case and gives officer appointments, equity grants, annual authorizations and standard contract approvals as examples. For these, it finds a prior consent that closely matches, adapts that document to the current action and produces a clean draft. Major one-off actions are treated differently: the skill says outside counsel review is prudent for them whatever it produces.